The `content-creation` skill in Anthropic's marketing plugin titles case studies with the pattern "[Customer] achieves [result] with [product]". A snapshot, set in a sidebar or callout box, lists customer name, industry, company size, product used and key result. The story then moves through the challenge the customer faced, the solution and how it was implemented, and results given as quantified outcomes with specific metrics. A customer quote follows, and a call to action invites readers to learn more, get a demo or read more case studies.